When a Zoom RTMS client ignores the video settings it was given, the order of the configuration calls is the thing to change, according to the RTMS SDK quickstart in the partner-built Zoom plugin (anthropics/knowledge-work-plugins). Video must be configured first and audio second. In the `@zoom/rtms` SDK, that means `client.setVideoParams` goes ahead of `client.setAudioParams`.

```javascript
const client = new rtms.Client();
// 1. video first
client.setVideoParams({ contentType: 3, codec: 7, resolution: 2, fps: 25, dataOpt: 3 });
// 2. audio second
client.setAudioParams({ contentType: 2, codec: 4, sampleRate: 3, channel: 2, dataOpt: 2, duration: 20, frameSize: 960 });
```